**Q: When a stop's logged duration doesn't match its timestamps, I believe the morning-plant-pulse short page leaves those minutes out instead of counting them. Have I got that right?**

You have. The short Operations page in the Claude for Manufacturing plugin holds those minutes out, just as the full Operations page does under step 4 of the daily-production-report skill (`daily-production-report/SKILL.md`). Both pages treat such a stop the same way so that the short page's Month view always equals the full page. The disagreement stays visible to the reader: the conflict is listed on the stop's row and under each table.